Five to ten calendar days is the typical window for telling an institutional review board (IRB) about an unexpected, related serious adverse event, though the IRB's requirements set the actual timing. Deaths and protocol deviations that involve increased risk are also reportable to the board, and once a year the continuing review summarizes every serious adverse event. These points appear in subsection 8.3.6 of the preliminary protocols generated by the clinical-trial-protocol skill from Anthropic's anthropics/healthcare repository.